Lorikeet, as described in its Claude marketplace listing, is a platform used by complex and regulated businesses. Those businesses use it to give their customers a universal concierge. According to the listing, Lorikeet delivers this through AI agents that work across three channels: voice, chat and email. The platform is offered as a plugin in the Claude marketplace on claude.com.